Writing the test plan for a fleet-maintenance scheduler, an engineer wanted a full list of the moments when a helper agent stops and depends on her backend. She had one helper per depot and did not want to miss a case.

In a Claude Managed Agents multiagent session (beta), where a coordinator delegates to subagents that each run in their own thread, a subagent needs the client in two kinds of situation. The first is a tool call paused for approval. That happens when the tool's permission is `always_ask`, or when it is `auto` and no determination was reached. The second is a custom tool call whose result the client has to supply. Both are cross-posted to the primary thread with `session_thread_id` naming the origin. Her tests should cover an `always_ask` pause, an undetermined `auto` pause and a custom tool call, all read from the session stream.